**When a legal regime itself demands an impact assessment**

An activity may need a data protection impact assessment because a regulatory regime mandates one. That is the harder bar, and the data protection officer (DPO) or general counsel (GC) will likely be involved. In Anthropic's claude-for-legal Privacy Counsel plugin, Claude is instructed in such cases to look up the trigger under the applicable regime and to cite primary sources for it. The plugin's `use-case-triage` skill labels this outcome DPIA MANDATORY.